**Q: I'm our Microsoft 365 admin. What's the path for rolling out Claude in Word to a couple of departments?**

Deploy the Claude for Word add-in from the Microsoft 365 Admin Center at https://admin.microsoft.com:

1. Under Settings, Org Settings, User owned apps and services, turn on "Let users access the Office Store".
2. Go to Settings, Integrated apps, Add-ins.
3. Search Microsoft AppSource for "Claude for Microsoft 365".
4. Assign the add-in to the whole organization or, as in your case, to specific users or groups.

Two conditions can block this route. Deployment fails if your admin role is activated through Microsoft Entra Privileged Identity Management, so use an account with a permanently active role. If the Office Store setting stays disabled, the add-in may not appear for users, and a custom manifest deployment is the workaround.